**What to settle before clicking save**

Assume there is no way back from two selections on the Claude Console's Data retention page when you set up the Enterprise Frontier Safeguards beta for a Claude Platform workspace. First, the bucket you pick gets tied to this organization after a workspace uses it, and you should plan as though the tie lasts. Second, picking your own key under **Encryption key** attaches a customer-managed key, and the attachment can't be reversed. The key is optional, while the bucket is required.